The request ID of a failed Claude API call is available in two places. It appears in the `request-id` header, which already existed, and since August 19, 2025 it is also included directly in the error response body. The body copy was added alongside the header, so the `request-id` header remains available.